**Q: Beginner question: where do "output-token share" and "turns per task" come from when I'm preparing a Claude cost-reduction search?**

They come from transcripts you already have. Before searching model × effort combinations, you run the baseline configuration several times to set a noise bar, a measure of how much the eval score varies between identical runs. Reading those repeats gives you the portion of tokens that are output and the number of turns a task takes, with no extra runs.

These are two of the three signals in the round-0 diagnostic, which happens before the grid spends anything. The third, effort sensitivity, is the one that costs something: one or two cheap cells on the old model at a different effort.